**Our professor has only uploaded a few documents so far. Will the legal-clinic research skill mention that to students?**

It is set up to, provided the `LIMITED DATA` flag is set under `## Seed documents` in the clinic's configuration file, CLAUDE.md. Seed documents are the files the supervising attorney uploaded, such as the handbook and prior memos. With that flag set, the `research-start` skill in Anthropic's legal-clinic plugin tells Claude to add a one-line note: "Clinic has fewer than 10 seed docs; your professor's precedent bank is thin — lean harder on primary sources and flag what's missing for your supervisor."